Worried that an hour of agent time will be expensive, the developer at a mobile puzzle studio is trying to shorten the sessions of a unit-test-writing agent. Anthropic's worked example for Claude Managed Agents shows where the money actually goes.

It covers a 1-hour coding session on Claude Opus 5.6, priced at $4 per million input tokens and $20 per million output tokens:

| Line item | Calculation | Cost |
| --- | --- | --- |
| 50,000 input tokens | 50,000 × $4 / 1,000,000 | $0.20 |
| 15,000 output tokens | 15,000 × $20 / 1,000,000 | $0.30 |
| Session runtime | 1.0 hour × $0.08 | $0.08 |
| Total | | $0.58 USD |

Runtime is the smallest item. Output is the largest, costing more than input despite far fewer tokens. For a session shaped like this one on Claude Opus 5.6, tokens make up $0.50 of the $0.58.